**`text_from_message(message)`: extracting text from a Claude message in Python**

`text_from_message(message)` is an application helper that turns a full Claude message into a single string. It looks through `message.content`, keeps the blocks whose `type` is `"text"`, and joins their `text` values with newlines. In tool-enabled code for Claude on Google Cloud's Vertex AI, where the request helper returns whole messages from the Anthropic Python SDK, it is useful for displaying the final response to users.

```python
def text_from_message(message):
    return "\n".join(
        [block.text for block in message.content if block.type == "text"]
    )
```